An undergraduate practicing for the Putnam must choose an arrangement of marked cells that makes some quantity as good as possible. She puts the marks down the diagonal because it looks neat, and then finds a messier arrangement that beats it.

The "spread vs cluster" pattern in the math-olympiad skill explains the surprise. It appears in the skill's reference file `known_constructions.md`, in the GitHub repository anthropics/claude-plugins-official. For optimization problems over permutations or configurations, the pattern says the symmetric choice is often the worst case, not the best. Its examples of symmetric choices are the identity permutation, the diagonal and regular spacing. The reason it gives is that the intuition "symmetric = optimal" fails when the objective rewards large substructures that symmetry prevents. The claim is "often", not "always", so her check is to ask whether her objective rewards something large that the diagonal rules out.